The scaffold template in Anthropic's archived riv2025-long-horizon-coding-agent-demo repository is the directory `frontend-scaffold-template/`. It holds a pre-configured React+Vite project that the coding agent copies as a starting point. A second term, the build plan, refers to the file `prompts/canopy/BUILD_PLAN.md`. This file is the full specification that the agent reads and implements when it builds Canopy, the demo app.